Every so often, a network-troubleshooting agent gets its summary request refused. The logs show a pattern: it happens when a timer fires just after Claude has asked to run a ping test and before the output has gone back.

The agent uses on-demand compaction, the Claude API beta `compact-2026-09-04` that summarizes earlier messages when a request includes `"compaction": {"type": "summarize"}`. The API rejects such a request if its last assistant turn is still waiting on a tool result.

The fix is ordering. The agent finishes the ping test and sends the tool results in a normal request first. It can then build the compaction request from exactly that request's `messages`, where the tool call has its answer. The timer should mark compaction as due and let the loop trigger it once no call is outstanding.